**Looking back at a finished Managed Agents run**

Suppose you need to review what an agent did in a Claude Managed Agents session that ended earlier, and the session no longer shows up in the default list view. If it was archived, its event history, its configuration and its record still exist, and the session ID is enough to retrieve it. Agents and environments behave the same way. This retention for audit and later lookup is a property of archiving, which marks a resource as finished while preserving the information about it.